A client process that restarts while its agent keeps working has to catch up on what happened and then continue live. In Claude Managed Agents (beta), a new stream carries only events emitted after it opens, so the full event history fills in the rest. The stream is opened before the history is listed, the history seeds a set of seen event IDs, and live events whose IDs are in that set get skipped. Where the session uses async tools, calls in the history that are still waiting must be answered too. This is how to reconnect without missing events.